**Briefing: Claude Code fast mode arrives on Google Cloud (November 10, 2026)**

Anthropic's changelog on claude.com carried an entry dated November 10, 2026, titled "Fast mode in Claude Code is now supported on Google Cloud." It announced that people running Claude Code on Google Cloud could now use fast mode, the alternative to Claude Code's standard speed, with the Claude Fable 5.2 model.

**Where it applies.** The announcement named three regions: Global, US, and EU. Fable 5.2 was the model it named for fast mode on Google Cloud, and it listed no other regions or models.

**What happens on refusal.** Google Cloud can refuse fast mode. Anthropic stated that in that case Claude Code falls back to standard speed. The subtitle of the entry put this condition next to the region list: "In the Global, US, and EU regions, falling back to standard speed if Google Cloud refuses it." Turning fast mode on therefore does not guarantee that Claude Code will be running at fast mode speed on Google Cloud, because the platform's refusal returns it to the standard speed.

**How the changelog classified it.** Each label on the entry narrows its audience. The feature label was Fast mode, the department label was Engineering, and the account type was API. A reader sorting Anthropic's changelog by account type would find the Google Cloud fast mode announcement under API accounts.